`comps-analysis` is the component of Claude's Pitch Agent plugin that builds comparable company analyses, also known as comps. The marketplace listing calls these analyses "institutional-grade" and says they contain operating metrics, valuation multiples and statistical benchmarking. Output comes in Excel/spreadsheet format. Public company valuation is one of the uses that the listing names for the component.